**Questions and answers: direct messages with Claude Tag**

Claude Tag is Claude working in a team's Slack, on Team and Enterprise plans. These answers assume it is enabled for the organization.

*Do I have to mention Claude in a direct message (DM)?*
In a one-to-one DM you don't, as long as DMs are enabled. The same holds in a thread Claude Tag is already in, until someone quiets it. At the top level of a group DM that includes Claude, or of a channel, it replies unprompted only sometimes, when it judges it can answer the question or take on the task.

*Can I DM Claude Tag without a Claude account?*
You can for a limited time that the organization pays for, if you are a full workspace member rather than a Slack guest and Claude Tag is on in that workspace. Otherwise you need a connected Claude account.

*What else has to allow it?*
`Allow direct messages` must be on, and `Who can tag Claude`, which applies to DMs too, must include you. Both are on the Claude Tag page. On Enterprise Grid only, your home workspace must also be paired. Any one unmet condition blocks the one-to-one DM.

*Why is a group DM with a partner company ignored?*
Claude Tag doesn't answer group DMs that include someone from another company through Slack Connect. It also skips those in a workspace still set to Legacy and, on Enterprise Grid, those whose members have no workspace in common.

*What happens when a Slack guest is in the group DM?*
Outside Enterprise Grid the guest setting applies. Its default is `Restrict`, under which Claude Tag posts its guest notice instead of answering.